When a user types a follow-up, or when an application has a tool result to hand back, that content has to reach the Claude Managed Agents (beta) session. Both cases take the same route: the content is posted to the session as an event.

```
POST /v1/sessions/{session_id}/events
anthropic-beta: managed-agents-2026-04-01
```

A `GET` on this path only lists events, so the `POST` method is what makes it a send. The operation is named SendEvents.